**Q: We have long-running chats that began on Claude Opus 5. Must we start them over, or strip the thinking, before pointing them at Claude Fable 5.1?**

Neither step is needed. Upgrading a Claude API conversation away from the model it started on does bring in the preserved-thinking model check, which asks whether the new model reads `thinking` blocks from the model that produced them. As of 2026-09-03, an upgrade doesn't fail the request: it returns 200 with `prefix_mismatch_behavior` set to either `"error"` or `"drop_block"`.

For your pair of models, the reasoning is kept as well. Claude Fable 5.1 reads blocks produced by Claude Opus 5, so they are fed to the model and counted in input tokens, and `input_transformations` is `[]`.